**Glean calls itself "enterprise memory." Is that meant for Claude alone, or for other apps too? And is there any automation?**

It is meant for more than Claude. Glean's listing in the Claude marketplace presents Glean as an AI assistant's "enterprise memory," and says this gives Claude and other MCP-enabled applications deep knowledge of a company's context wherever the user works. MCP-enabled applications are those able to connect to an MCP server, such as Glean's Remote MCP server. On automation, the listing says that custom agent workflows enable "powerful automation tailored to your organization." Both the memory label and the automation statement are claims made by the listing.